An "as of [date before earnings]" label is what Claude should look for when pulling consensus numbers, because it establishes that the consensus predates the announcement. Beat/miss analysis, which sets reported results against estimates, must use estimates dated before the earnings release. The named providers are Bloomberg, FactSet, Refinitiv and Yahoo Finance. This pre-announcement requirement is flagged as critical in the earnings-analysis skill, which belongs to the earnings-reviewer plugin in Anthropic's financial-services GitHub repository.